**Q: First time working with groups here. Using the Anthropic Go SDK, how do I see who's in an RBAC group and put someone new in it?**

Membership of an RBAC (role-based access control) group lives on the beta service `client.Beta.Organization.RBACGroups.Members`. Both operations take the group ID as their string argument and share the path /v1/organizations/rbac_groups/{rbac_group_id}/members. `List` sends GET with an `anthropic.BetaOrganizationRBACGroupMemberListParams` query and returns `*pagination.PageCursor[anthropic.BetaRBACGroupMember]`. `Add` sends POST with an `anthropic.BetaOrganizationRBACGroupMemberAddParams` body and returns one `*anthropic.BetaRBACGroupMember`.

```go
var query anthropic.BetaOrganizationRBACGroupMemberListParams
page, err := client.Beta.Organization.RBACGroups.Members.List(ctx, rbacGroupID, query)

var body anthropic.BetaOrganizationRBACGroupMemberAddParams
member, err := client.Beta.Organization.RBACGroups.Members.Add(ctx, rbacGroupID, body)
```